Submit, check, read: an asynchronous Claude job in Java goes through those steps, and each has its own call. A nightly task might hand over its prompts, look again later to see how far processing has come, and finally pull down the answers. With the Message Batches API in the Anthropic Java SDK, the steps map to `create(...)`, `retrieve(batch.id())` and `resultsStreaming(batch.id())`, all reached through `client.messages().batches()` on the SDK client.

```java
// batchParams is a BatchCreateParams
MessageBatch submitted = client.messages().batches().create(batchParams);
MessageBatch current = client.messages().batches().retrieve(submitted.id());

// once processing has ended
try (StreamResponse<MessageBatchIndividualResponse> results =
        client.messages().batches().resultsStreaming(submitted.id())) {
    results.stream().forEach(response -> System.out.println(response.customId()));
}
```